Which platforms are connected and healthy, which high-value channels are missing, and how campaigns and repurposing are being used all fall under Platform Coverage & Growth. That is one dimension of the social-media audit in the Antwork plugin for Claude, and the agent that owns it is `antwork-growth`.